# Code review: the `create_subagents` handler

This review covers the spawn handler in the async subagents pattern from the Claude Cookbook's async multi-agent orchestration recipe, which runs on the Anthropic Python SDK, `asyncio` and `claude-opus-4-8`. In that pattern a lead agent calls a custom tool, `create_subagents`, to start helper agents. `hub` tracks inboxes and statuses, `run_agent` is the recipe's tool-use loop, and `BASE_TOOLS` holds the `send_message` and `wait_for_message` definitions.

```python
helpers: dict[str, asyncio.Task] = {}

async def _create(block):
    base = block.input["base_instruction"]
    per = block.input.get("per_subagent_instructions") or [""]
    spawned = []
    for suffix in per:
        h = hub.new_name()
        helpers[h] = asyncio.create_task(
            run_agent(
                hub,
                h,
                system=f"You are {h}, a helper.",
                first_user_turn=f"{base}\n\n{suffix}".strip(),
                tools=[SLEEP, *BASE_TOOLS],
                extra_dispatch={"sleep": dispatch_sleep},
            )
        )
        spawned.append(h)
    return f"spawned: {', '.join(spawned)}"

async def dispatch_sleep(block) -> str:
    s = int(block.input["seconds"])
    await asyncio.sleep(s)
    return f"slept {s}s"
```

**Inputs match the schema.** `base_instruction` is required, so direct indexing fits. `per_subagent_instructions` is optional, an array of strings with `maxItems` 10, so `.get` fits.

**The list length sets the headcount.** Each entry produces one helper. A missing or empty list turns into `[""]`, which yields exactly one helper, and `.strip()` trims the blank lines so that its first turn is only the base text.

**Nothing waits on the helpers.** The loop creates tasks without awaiting them, so the lead gets the names back immediately while the helpers run alongside it.

**Names and handles are kept.** `hub.new_name()` issues helper1, helper2 and so on, and each task is stored in `helpers` under that name.

**The helper toolset is narrow.** A helper can message and sleep, but it has no `create_subagents`, `get_status` or `kill_subagents`.

**`SLEEP` is a placeholder for domain logic.** This client-side tool requires an integer `seconds` from 0 to 10. Real tools would take its place in `tools` and `extra_dispatch`.